**From a button click to an updated record**

Before a design review, Hana, an architect at a recruiting software firm, needs to write down every step between a recruiter clicking "schedule interview" and the interview's status changing in her database. She wants the shortest sequence that still covers everything.

The Zoom plugin for Claude gives a minimal flow in its guide "Meeting + Webhooks + OAuth Refresh Orchestration":

```text
client request
  -> TokenBroker.getToken()
  -> POST /v2/users/{userId}/meetings
  -> persist meeting + idempotency key
  -> Zoom sends webhooks to your ingress
  -> verify signature
  -> enqueue event
  -> projection worker updates meeting state
```

`TokenBroker` is the central cache of the access token, with a refresh lock. The idempotency key is saved alongside the meeting, and the guide applies such a key to avoid duplicate state updates. The ingress is the app's webhook endpoint: it checks the signature and queues the event. Changing the meeting's state is left to the projection worker.